Priya maintains six services for a logistics startup, each in its own repository. On Monday mornings she wants to ask her AI assistant what changed, what is waiting for review and what tickets are open, without opening every project in turn.

The GitKraken plugin, listed in the Claude plugin marketplace, addresses this need. It connects Claude to a user's real Git and project management context. That context has four parts: commits, branches, pull requests and issues. The connection reaches across every repository the user works in, so Priya is not limited to one project at a time.

After installing the plugin, she asks Claude questions about her repositories and project management data. One prompt suggested in the plugin's listing fits her routine directly: "What's the status of my open pull requests across all repos?"